Yardi Matrix names its intended users in its Claude marketplace listing. The plugin, which offers real estate market intelligence and can be added to Claude, says it is designed for analysts, investors and asset managers. The listing describes these users as people who need reliable real estate data quickly so that they can make informed decisions.